A flight-rebooking agent on the Claude API reasons, searches for seats, gets the results and reasons again, all to answer one traveler message. Its developer is choosing a `max_tokens` value and fears the reasoning from the first step eats into the allowance for the second.

It doesn't. One turn can span several requests, as in this tool loop, and thinking is accounted for by where it came from:

- Thinking generated in the current request counts toward `max_tokens`, uses the context window and is billed as output.
- Thinking from earlier requests of the turn in progress doesn't count toward `max_tokens`, but it still uses the context window and is billed as input.

So the value must leave room for each request's new thinking, while the earlier steps' thinking shows up in window usage and input charges.